At a regional newspaper, the managing editor has reached the last screen of putting Claude into the newsroom's Slack. The final button won't respond, and he suspects something earlier went wrong.

The cause is on the same screen. In Step 4 of setup for Claude Tag (Claude working in Slack channels, on Team and Enterprise plans), the step may list public channels. When it does, `Launch Claude Tag` stays unavailable until at least one channel is selected.

He picks the channel where the pilot will run and presses `Launch Claude Tag`. Claude Tag joins the public channels selected at launch, and members bring it into others one at a time afterward. If he leaves the page first, the Slack pairing is saved, but his choices on the Launch step aren't.